**Q: Mid-task, my computer use agent stopped to ask whether an on-screen instruction came from me. I didn't build that. What's going on?**

This matches the prompt injection defense that comes with the computer use tool. Classifiers automatically scan what the tool returns, screenshots included. When they spot a potential injection, they steer Claude to check that the instruction really came from you before acting on it.

The protection doesn't suit every case, such as a workflow with no human in the loop. To opt out, contact support at https://support.claude.com/en/. Even with the classifiers running, the other precautions still matter: a minimally privileged virtual machine or container, no sensitive data, a domain allowlist, and human confirmation of consequential steps.